**Is the normal batch client enough for a beta feature?**

*Terse version: Ruby, Claude API, batch job, need a beta. Keep `client.messages.batches` and add a flag?*

A flag alone isn't the pattern. For beta features, the Claude Ruby SDK uses a different path to Message Batches: `client.beta.messages.batches`, with `beta` inserted before `messages`. You then pass `betas:` as an argument of the call itself, beside `requests:`, not within a request's `params` hash.

```ruby
batch = client.beta.messages.batches.create(
  betas: betas,
  requests: requests
)
```

In this snippet, `betas` holds the beta features you want and `requests` is your array of hashes with `custom_id` and `params`. A batch that uses no beta features goes through `client.messages.batches`.